**Q: My prompts for Claude work some of the time, and honestly I just keep tweaking words and hoping. Does Claude Academy have anything on testing prompts properly and writing better ones?**

The Claude Academy course "Building with the Claude API" has a module for each. The "Prompt evaluation" module walks through a typical eval (evaluation) workflow, generating test datasets and running the eval, then covers two ways of scoring results: model-based grading and code-based grading. The "Prompt engineering techniques" module comes right after it, with lessons on being clear and direct, being specific, structuring prompts with XML tags and providing examples. Each of the two modules finishes with its own quiz.